The org-planning skill is part of the human-resources plugin in the GitHub repository anthropics/knowledge-work-plugins. In that plugin, a skill is domain knowledge that Claude uses automatically when it is relevant. This one is described as covering "Headcount planning, org design, and team structure optimization," and it helps plan organizational structure, headcount and team design. Its definition is kept in the file `human-resources/skills/org-planning/SKILL.md`.